**`app.connect()` and widget startup order**

`app.connect()` is the last step when an MCP app widget, the interactive component a host renders in a chat iframe, starts up. The `build-mcp-app` skill of the `mcp-server-dev` plugin shows the sequence: construct `App` with a name and version plus an empty object, assign handlers such as `ontoolresult` before connecting, then await the connection. In the skill's example, the handler receives `{ content }` and parses the tool's JSON from the first content item.

```js
const app = new App({ name: "ContactPicker", version: "1.0.0" }, {});

// Set handlers BEFORE connecting
app.ontoolresult = ({ content }) => {
  const contacts = JSON.parse(content[0].text);
  render(contacts);
};

await app.connect();
```